**Messages between your Claude Code sessions on different machines**

When you run Claude Code on more than one computer, messages can pass between your own sessions on those machines. They travel over the Remote Control connection, the same one that lets a phone, tablet or browser follow a local session through claude.ai/code or the Claude app. The feature that exchanges these messages among your sessions is called cross-session messaging.